**Q: Where in claude.ai do I actually edit the Claude Desktop third-party settings?**

Open **Organization settings** on claude.ai and go to the **Desktop 3P** section. That is where the Enterprise Admin Console holds the configuration for Claude Desktop on third-party (3P). The fields there aren't a separate set of options: each field sets one of the documented configuration keys, the same keys that MDM profiles and other deployments use. What differs between deployments is where you set the keys, how they reach the app, and how you write their values. One exception: keys that Anthropic fills in from your organization's settings, such as its name, can't be set from the console.